Marcus maintains a component library, and he suspects that several components carry raw color values where a design token belongs. A token is a named value, such as a color or spacing step, that components are supposed to reference. His current method is searching by hand and keeping a spreadsheet of oddly named components.

The `/design-system` command in the Design plugin for Claude Cowork fits this job. It audits, documents or extends a design system, and it ships already structured to audit components for three things: naming, token use and hardcoded values. Marcus adds the Design plugin and runs `/design-system`, so he does not have to design that checklist himself. The same command serves him later when he wants the system documented or extended. If his admin manages plugins, the plugin may not be available to him yet.